**Finding a document's project, creation time and name**

To learn which project a document belongs to, call the Claude API compliance endpoint `GET /v1/compliance/apps/projects/documents/{document_id}/metadata` and read `claude_project_id`. The moment the document was created is reported as a date-time timestamp under `created_at`. Its file name is stored in `filename`. The tagged ID that identifies the project document itself, as opposed to its project, is the top-level field called `id`.